Checking whether a particular model, or a particular platform, produces watermarked text means opening support.claude.com. The article there titled "How Claude marks AI-generated content" holds the list of models and platforms covered by Anthropic's text watermark. A reader who is after background rather than a coverage list goes to anthropic.com instead and reads "How Claude's text watermark works."